"The block is bound to a different conversation" is not a Claude API error that a plain retry clears. This 400 `invalid_request_error` reports that a thinking block sent back in the history failed the prefix check, and resending identical history produces an identical failure. Correcting the application code that edited the history does not rescue the affected conversation either, as long as the edit remains in that conversation's history. Continuing it requires setting `thinking.block_binding.prefix_mismatch_behavior` to `"drop_block"` (with the `thinking-binding-controls-2026-08-01` beta header) or stripping the named block and all later `thinking` and `redacted_thinking` blocks.